**Do I need to import special classes to attach skills with the Python SDK for Claude Managed Agents, or will ordinary dictionaries do?**

Ordinary dictionaries do the job. Pass a list of them as the `skills` keyword argument when you create the agent:

```python
agent = client.beta.agents.create(
    name="Financial Agent",
    model="claude-opus-5-6",
    system="You are a financial analysis agent.",
    skills=[
        {"type": "anthropic", "skill_id": "xlsx"},
        {"type": "custom", "skill_id": "skill_abc123", "version": "latest"},
    ]
)
```

Each dict has a `type` and a `skill_id`. With `"anthropic"`, the ID is a pre-built skill's name, here `"xlsx"` for Excel. With `"custom"`, it's the ID from the Skills API. The `version` key is optional on both kinds and defaults to `"latest"`. Agent creation is a beta call that uses `managed-agents-2026-04-01`.